**Subscriptions and event occurrences in MCP Events**

A subscription in the Events extension of the Model Context Protocol (MCP), defined by SEP-3415 (created 2026-10-05) for protocol revision `2026-07-28` and later, is made with the pair `(name, arguments)`: the event type's name and the subscription arguments. The client then receives event occurrences in this form:

```
{eventId, name, timestamp, data, cursor}
```

The `cursor` is an opaque, server-defined value used to resume after a disconnect. The canonical list of subscriptions belongs to the client.